An agent built on Claude Managed Agents can search the web from the start, because its agent toolset has that capability on by default, although `max_uses`, `citations` and `cache_control` are absent there. A Messages API caller has to opt in. To cap searches, restrict domains or set a user location in the Messages API, place those options (`max_uses`, domain lists, `user_location`) on a tool object inside the request's `tools`. That object is the web search tool, and its name is `web_search`.